`IMeetingCameraHelper`, in the Zoom Meeting SDK, controls the PTZ (Pan-Tilt-Zoom) cameras of remote participants. It works only for participants who have granted permission. Each helper is tied to one user, whose ID is passed to `GetMeetingCameraHelper` on the video controller. A null return means that the user doesn't exist or doesn't have a controllable camera, so the Zoom plugin's Windows Meeting SDK example checks the pointer before going on:

```cpp
unsigned int targetUserId = 12345;
IMeetingCameraHelper* cameraHelper = videoCtrl->GetMeetingCameraHelper(targetUserId);
if (!cameraHelper) {
    // User doesn't exist or doesn't have controllable camera
    return;
}
```